**Orchestration patterns versus path names in the Zoom plugin**

Someone using the partner-built Zoom plugin in anthropics/knowledge-work-plugins may need either an orchestration pattern or the exact path of a Zoom Team Chat API endpoint, and the plugin keeps these in different places. Orchestration patterns belong to the `../examples/` directory, which is not canonical for path names. Discovering endpoints and taking inventory of them is the job of the rest-api skill's Team Chat reference, `references/team-chat.md`, which sets out this division in its own notes.